**When account setup comes before the first request on Google Cloud**

A developer who wants Claude API endpoints run by Anthropic, with billing through Google Cloud Marketplace, begins by setting up an account and sends a first request after that. This is the onboarding order for Claude Models on Google Cloud (Anthropic managed). The other way to use Claude through a Google Cloud project, the Google managed offering, has a different starting point: its path opens with SDK installation, and it involves no Anthropic organization.